Which timestamp starts the response clock for a Safety Case, the investigation request in Enterprise Frontier Safeguards (beta)? It is the moment Anthropic sent the case, given in UTC as `created_at`, and your team has 7 calendar days from then. Don't count from `updated_at`, which marks only when Anthropic last updated the file. A case with no valid response in that time closes as `window_ended`, one that Anthropic has a response for closes as `responded`, and one that Anthropic ends early closes as `ended_by_anthropic`. All three appear in `status.reason.type`.